**Q: Newbie here. What does "session thread" actually mean in Claude Managed Agents, and what creates one?**

A session thread is the place where a single agent does its work. In Claude Managed Agents (beta), a multiagent session gives every agent its own session thread. Suppose one agent delegates research to a subagent and drafting to another: each of them works in a separate thread, and to examine what the research agent did, you look at that agent's thread.

Multiagent delegation isn't the only origin. A workflow run creates session threads as well, so a session that runs workflows can contain threads that belong to a run. You can list, interrupt, and archive threads, though a workflow run's threads follow different rules for interrupting and archiving.